**The `user_oauth` profile for a Linked billing sandbox**

`user_oauth` is the authentication type of the profile that lets a sandboxed client use a Linked billing customer's OAuth access token (Claude Platform OAuth, beta). Create a configuration directory in the sandbox and save the profile inside it as `configs/customer.json`:

```json
{
  "version": "1.0",
  "authentication": {
    "type": "user_oauth"
  }
}
```

The profile has no `client_id` on purpose. If one is present, the Anthropic SDK expects the file to contain a refresh token and refreshes the token itself.